**Change request: enable Claude by default in the engineering Slack workspace**

**Summary.** An organization owner connected the engineering workspace to Claude Tag last week. This change manages its settings with Anthropic's Terraform provider, which uses the Claude Tag API (beta, for Claude Enterprise organizations only).

**Provider state.** The provider is installed, and `organization_id` in the provider block holds our Claude Enterprise organization's ID.

**Proposed configuration.**

```hcl
data "anthropic_beta_claude_tag_slack_workspace" "engineering" {
  find_one_by = {
    slack_workspace_id = "T01ABCD2EFG"
  }
}

resource "anthropic_beta_claude_tag_slack_workspace" "engineering" {
  id = data.anthropic_beta_claude_tag_slack_workspace.engineering.id

  settings = {
    enabled = true
  }
}
```

The data source starts from Slack's ID for the workspace and finds the matching `slws_` ID, which the resource takes as its `id`.

**Expected effect.** Claude turns on in every channel that has no value of its own. Channels that set their own value keep it.

**Risk 1: spending.** Claude Tag carries no monthly limit of its own until a person saves one in claude.ai. The workspace is newly connected, so the Claude Tag spend limit has to be checked before the apply.

**Risk 2: lost settings.** The resource manages a workspace that is already set up, and its first apply clears any stored setting that `settings` omits. Cleared settings can't be restored, and clearing them can turn Claude on or off. The block above lists only `enabled`.

**Conditions for approval.**

- The Claude Tag spend limit has been checked.
- Each stored setting we want to keep has been added to `settings`, or this request is resubmitted as an import of the workspace.